After deploying her S3 bucket and roles, a developer on a customer-support ticketing product clicks the test button in the Claude Console. The message she gets back says that Anthropic couldn't run the test. She starts rereading her IAM policies for a mistake.

The first thing to try is much smaller. The button is **Test setup** in the **Connect storage** dialog, which checks customer-owned storage for Enterprise Frontier Safeguards (EFS, in beta). Customer-owned storage keeps a workspace's Sealed Safety Data in a bucket in your own cloud account, and the test has to pass before a workspace can use the bucket.

For this particular message, she waits a few minutes and runs the test again. If she has closed the dialog, she can click **Finish setup** in **Storage destinations** and then **Test setup**. Should the same message keep appearing, she reports it to her Anthropic account team.